**Q: I keep switching to my browser while Claude Code works in VS Code, and then I miss it waiting on me. Can it ping me? I'd also like to know if caching got switched off somehow.**

Claude Code 2.1.354 added both to VS Code. The new look gained optional system notifications for when Claude needs you while you're in another window. To get them, turn on `claudeCode.systemNotifications`.

For caching, the release added a warning that appears when an environment variable turns prompt caching off. It covers `DISABLE_PROMPT_CACHING` as well as per-model variables such as `DISABLE_PROMPT_CACHING_OPUS`. You can dismiss the warning.